Three resources sit at the core of Claude Managed Agents, namely the agent, the environment and the session. Someone who wants to learn how to take these three and turn them into a production-grade agent that is built and shipped is the audience for an on-demand Anthropic webinar, a hands-on workshop called "How to ship and scale agents with Claude Managed Agents."